Keeping API keys out of prompts and source code while still letting an agent authenticate to CLI tools and other services is the job of one Claude Managed Agents feature. Secrets are stored securely and exposed to the agent as environment variables when it runs. Anthropic calls this store a vault.